The `include_inherited` parameter decides what the `settings` object contains when the Claude Tag API (beta, Claude Enterprise organizations only) returns Slack channels or workspaces from a `GET` request. All such requests accept it in the query. Its default, `false`, returns only stored values and fills every unstored setting with `null`. Passing `true` returns the values in effect once inheritance is resolved, and in that case `enabled` and `guest_policy` always have a value. Java and PHP spell it `includeInherited`; C# and Go use `IncludeInherited`.